Picture a moving company's estimator that plans three lookups: the building record, truck availability, then crew schedules. The building record comes back saying "fourth floor, no elevator", which should change the crew that the job needs. The developer's worry is an agent that carries on down its original list.

Interleaved thinking on Claude Platform addresses this. It is reasoning between tool calls, so a supported model such as Claude Sonnet 5.6 can think again after the building record arrives and revise what it does next. The agent adjusts its plan to what it finds, which matters whenever a step depends on what a tool returned.

The feature is part of adaptive thinking and is on by default in the Messages API. The model determines which results need more thought. If it moves on too fast, raise effort or add a system prompt line asking it to reflect after each result.